**Q: We just got the claude-tag-oncall plugin for @Claude in Slack. Is there a recommended order for introducing it to a team?**

Yes. The README for claude-tag-oncall, in Anthropic's `anthropics/claude-tag-plugins` repository, suggests a five-step rollout. First, set up oncall with the `oncall-init` skill in the team's monitoring channel, the standing channel where its alerts land. Second, start with the handoff, the report produced at rotation change. Third, ask for sitreps (situation reports) during real incidents. Fourth, use the `incident-investigate` skill on real incidents and alerts with a person working alongside it. Fifth, add a periodic self-review routine, plus any other sweeps the team wants, such as a morning list of unanswered alerts.